**`events.stream` (Managed Agents, Rust)**

`events.stream(&session.id)` opens the server-sent event stream of a Claude Managed Agents session in the Rust SDK's beta API. The stream carries only events that happen after it opens, so the order is fixed: open the stream, send the user message, then read. Each `try_next()` call yields an event to `match` on.

```rust
use anthropic::types::beta::sessions::events::{
    BetaManagedAgentsEventParams as UserEvent,
    BetaManagedAgentsStreamSessionEvents as Event, EventSendParams,
};

let events = client.beta().sessions().events();
let mut stream = events.stream(&session.id).await?;
let event = UserEvent::user_message("Write a script that prints the first 20 primes");
events
    .send(EventSendParams::builder().session_id(&session.id).events([event]).build())
    .await?;

while let Some(event) = stream.try_next().await? {
    match event {
        Event::SessionStatusTerminated(_) => break,
        _ => {} // add arms for the other events you handle
    }
}
```